A developer at a staffing agency is rewriting her tool definitions so that a script written by Claude can call them. Her descriptions say what each tool does, such as "gets hours," but nothing about what comes back.

With programmatic tool calling in the Claude Messages API, that gap matters. Claude writes a script, the code execution tool runs it in a container, and tool results go to the script instead of to Claude. The script has to parse each result, so every tool's description should state the shape that the result takes.

A description for a `get_employee_hours` tool names the format, the keys and the types:

```
Returns one engineer's hours for the month as JSON: {"name": str, "billable_hours": float, "utilization": float 0-1}
```

She writes a similar line for each tool that carries `allowed_callers`, the field marking tools the script may call.